**Annotated skeleton for the last `narrative.md`**

When a `/claude-api hillclimb` loop on a Claude-powered app ends, `narrative.md`, the running written account of the loop, gets one final rewrite. The order of work is fixed: put the codebase at the version that won on test, rewrite `narrative.md`, then regenerate `report.html` a last time with the full or lite builder.

The file's layout runs in this order:

```markdown
(final status table)

**Recommended change**

**Versus baseline**

**Why trust this**

**What else was tried**
```

The status table keeps its place on top, and the four headings under it form the executive summary.

Which number leads the result depends on how the eval cases were split:

- **Train/test split.** The headline is the test-score delta, baseline versus winner. The per-round runs already produced both scores, so they can be read from the record.
- **No split.** Report the delta on the whole set and attach the label **directional**.
- **Optional three-way split.** Run the held-back test slice now, at the end of the loop, on exactly two versions: the baseline and the winner. Intermediate rounds are not run on it.

Improvement on the train cases, the ones read while iterating, is supporting detail and is not the claim. If the test delta is within noise of zero, because the confidence intervals overlap or a paired test over cases isn't significant, the honest report says so plainly and recommends not merging.